A successful listing of local sessions (sessions on users' machines) does not prove that their transcripts can be read. Anthropic's Compliance API can return session metadata while answering requests for the transcript content with 503 Service Unavailable. One condition that yields this combination is an organization whose customer-managed encryption key cannot currently be used.